**Where claude.ai stops a person but the API does not**

Someone working in claude.ai meets two walls with project tags: without edit rights to a project they can't set its tags, and a tag key that is required on newly created projects lets them swap the value but not clear it. Neither wall applies to a Claude Admin API key that holds the project tag scopes. Using the beta project tag endpoints, such a key can clear a required value and can read or set tags across the organization's projects, even private projects, apart from those that answer with a `404` error.